The Zoom Cobrowse SDK API reference, a file in the rest-api skill of the partner-built Zoom plugin in Anthropic's knowledge-work-plugins repository, gives two addresses under its "Canonical Source" heading. One is the OpenAPI JSON document that the reference mirrors, and the other is the base URL of the API.

```
OpenAPI JSON: https://developers.zoom.us/api-hub/cobrowse-sdk/methods/endpoints.json
Base URL:     https://api.zoom.us/v2
```